**No load balancer in front of the discovery provider**

Anthropic obtains a SPIRE trust domain's discovery document and signing keys (the JWKS) over HTTPS when it validates tokens for Claude API federation in `discovery` mode, so TLS has to be terminated somewhere. A load balancer ahead of the SPIRE OIDC Discovery Provider can do it. Deployments without one can let the provider handle TLS through its built-in ACME support, with an email address and the terms-of-service flag set in the `acme` block:

```text
acme {
    email        = "platform@example.com"
    tos_accepted = true
}
```